A consultant named Teo builds admin scripts for three clients and wants to reuse one that looks up plugin details by ID. The first client has a Claude Enterprise organization. The second uses only a Claude Platform (Claude Console) organization. The third is on Claude Enterprise with HIPAA readiness enabled.

His script calls Get Plugin, `GET /v1/organizations/plugins/{plugin_id}`, which belongs to the Claude API's Plugins API. That API is available to Claude Enterprise organizations only, so the first client can use the script. The second client cannot, because Claude Platform (Claude Console) organizations have no access to the Plugins API. The third client cannot either: organizations with HIPAA readiness enabled are excluded. Before quoting the work, Teo checks both conditions for each client, the type of organization and whether HIPAA readiness is turned on.